**Q: On Enterprise Grid, if I configure a shared channel under workspace A, does workspace B's copy pick up the model and instructions too?**

It doesn't. In the Claude Tag API (beta, Claude Enterprise organizations only), `enabled` is the sole setting inherited between workspaces of a Slack Enterprise Grid. When neither the channel nor its own workspace B sets `enabled`, a `true` stored for that channel under workspace A overrides your organization's Slack defaults, and a read with `include_inherited=true` returns that `true`.

Treat the returned value with caution. In channels shared across workspaces, Claude might follow your Slack defaults alone, and no API response shows when that's the case.